**Docker image build and push in the Long-Horizon Coding Agent demo**

The deployment checklist for new forks in LEARNINGS.md, part of Anthropic's archived repository anthropics/riv2025-long-horizon-coding-agent-demo (built for AWS re:Invent 2025), ships the agent's Docker image in three steps: log in, build, push. `<REGION>` stands for the target AWS region, and `<ECR_URI>` is the ECR repository URI reported by `make show-config`.

```bash
aws ecr get-login-password --region <REGION> | docker login ...
docker build --platform linux/arm64 -t <ECR_URI>:latest .
docker push <ECR_URI>:latest
```

The same `latest` tag appears in both the build command and the push command.